When a federation rule stops being enabled for one workspace, the Claude Compliance API records which rule and which workspace were involved. The rule appears in `federation_rule_id`, and the tagged ID of the workspace that lost the rule appears in `workspace_id`. In results from `GET /v1/compliance/activities`, this event is a `PlatformFederationRuleWorkspaceRemoved` object with the type `platform_federation_rule_workspace_removed`. The opposite change, enabling a rule for a workspace, is recorded as `platform_federation_rule_workspace_added`.